**How to shape one entry of a Message Batch**

Turning a Messages request into an entry for the Message Batches API means nesting its parameters and adding a label. The `model`, `max_tokens` and `messages` values, plus `system` if you use one, move into an inner object. Beside it goes an identifying string; `"image-analysis"`, `"multi-turn"`, `"simple-question"` and `"system-prompt"` are readable examples. The inner object is named `params` and the label is named `custom_id`, as this call to the Python SDK's `client.beta` method shows.

```python
import anthropic

client = anthropic.Anthropic()
response = client.beta.messages.batches.create(
    requests=[
        {
            "custom_id": "system-prompt",
            "params": {
                "model": "claude-sonnet-5-5",
                "max_tokens": 1024,
                "system": "You are a helpful science teacher.",
                "messages": [{"role": "user", "content": "Explain gravity to a 5-year-old."}],
            },
        }
    ]
)
```